The Cue — Beyond Slides plugin, found in the Claude marketplace, lists two components under "What's included". The first is called Cue, and it connects to cue.humanmeetsai.com. The second is called cue-decks, and it creates and revises animated presentations, pitch decks, workshop slides and print-ready documents in cue. These two entries make up the included items shown on the plugin's listing.